Matrix was built by Hebbia, a finance AI company, to make qualitative analysis of unstructured, proprietary documents systematic. A July 2026 claude.com article gives two example uses. In a data room with thousands of documents, the work is finding the relevant signal, citing it, and drafting each section of an investment memo. In a credit deal, it is extracting the full covenant package, both financial terms and operating restrictions, from the credit agreement, amendments and side letters. Such documents usually hold the information that gives customers an edge, yet they have been harder to analyze at scale than structured, quantitative data.